The quality checklist of the oss-review skill, part of the ip-legal plugin in Anthropic's claude-for-legal GitHub repository, has two items about coverage of the dependency list. The first reads "Every dependency has a classification, including transitives where available," where transitives are packages pulled in by other dependencies. The second reads "License-unknown packages are flagged, not defaulted to permissive." Claude is to confirm both before delivering the open source review memo.